**In the Migration Kit's survey build, I assume the `todos=` number a fixer puts in the file's trailer can be trusted as is?**

That assumption is what the check guards against. Anthropic's Claude Code Migration Kit, in `prompts/05-survey-build.md`, gives fixer agents a post-write check. After writing a file, the fixer runs:

```
grep -c 'TODO(port)' <file>
```

The count must equal the `todos=` value in that file's PORT STATUS trailer, and it has to be recounted mechanically, never narrated. The rule comes from an earlier migration run: Run 3 shipped a trailer claiming todos=1 where grep said 2. In the prompt's words, "the grep is the receipt, the trailer is the claim."